An investor who follows early-stage drug companies wants more than approval records. When sizing up a competitor to one of her portfolio firms, she also looks at its financial disclosures, its patent position, published studies and trade news.

Rhizome AI, listed as a plugin in the Claude Marketplace on claude.com, groups exactly these materials under the heading "Competitive context." According to its listing, that part of its datasets includes SEC filings, patents and PTAB decisions, PubMed, and RAPS/DIA news. These sit alongside its health authority material from the FDA, EMA and other regulators, so business and scientific sources are available next to the regulatory record. The listing also names keeping an eye on competitive intel as one of the things customers use Rhizome for. She adds it to Claude through the "Add to Claude" button on the listing.